**The Slack connection in claude.ai**

The Slack connection is made in claude.ai by an organization owner, and it links a Slack workspace to the organization. For as long as it stays active, the Claude Tag API (beta, limited to Claude Enterprise organizations) treats the organization as the owner of that workspace and of the workspace's channels. Requests for a channel or workspace outside that ownership get `404`, identical to the response for something that doesn't exist.